Details about a cloud session, such as its status and which product it came from, arrive in the same response as its messages when a Claude Enterprise organization fetches a remote session transcript from the Compliance API. This example has its messages removed:

```json
{
  "session": {
    "id": "cse_01WpQrStUvXyZaBcDeFgHjK6",
    "organization_uuid": "91012d09-e48b-438e-a489-1bebfd8fa6f9",
    "user": {
      "id": "user_01WxYzAbCdEfGhJkMnPqRsTu",
      "email_address": null
    },
    "agent_id": null,
    "started_by_user": null,
    "status": "active",
    "created_at": "2026-07-01T17:04:05Z",
    "updated_at": "2026-07-01T18:00:41Z",
    "product_surface": "cowork_remote",
    "claude_project_id": null,
    "scheduled_task_id": null,
    "tags": {}
  },
  "data": [],
  "next_page": null
}
```

Messages fill the paginated `data` array, `next_page` handles paging, and the descriptive object is called the `session` envelope.